A help desk bot for an internet provider starts each chat on Claude Haiku 4.5 and hands some chats to Claude Haiku 5.5 partway through. The developer assumes a new model needs a fresh start, so her routing code replaces the transcript with a two-line summary at the handoff.

The workaround is unnecessary. When a router or fallback moves a conversation between models on the Messages API, it should keep sending the conversation's whole history. For this direction in particular, a switch from Claude Haiku 4.5 to Claude Haiku 5.5 keeps the conversation's reasoning, which is carried in content blocks called thinking blocks.

She removes the summary step, sets `model` to `claude-haiku-5-5`, and sends the full `messages` list with the thinking blocks included. The result depends on the pair of models, and the reverse switch to Claude Haiku 4.5 drops Claude Haiku 5.5's blocks.